**Q: Once the authorization server has approved my metadata document, does it hand me a new client ID for the token request?**

No, you keep using the same URL. In the MCP authorization specification (version 2026-07-28), a client using Client ID Metadata Documents identifies itself by the HTTPS URL of its JSON metadata throughout the flow. After validation succeeds, the authorization server shows the user a consent page with your `client_name`. When the user approves, the server sends an authorization code via the `redirect_uri`. Your client exchanges that code for an access token, again passing the URL, for example `client_id=https://app.example.com/oauth/client-metadata.json`. It then sends MCP requests to the MCP server with the access token.